Two editors at a news site tune the same headline-writing assistant, and now and then one person's save silently wipes out the other's. Their developer is considering a lock table in his own database.

Claude Managed Agents (beta) already handles this on UpdateAgent, `POST /v1/agents/{agent_id}`, which changes a saved agent configuration. Its `version` field is optional. When a request supplies it, with a value >= 1, the update uses optimistic concurrency: a version mismatch returns HTTP 409. When a request omits it, the update is unconditional and the last write wins, which explains the overwrites.

The fix is to send the `version` that the editor was working from. On a 409, the tool can fetch the agent again with `GET /v1/agents/{agent_id}` and let the editor reapply the change. Raw requests need the `anthropic-beta: managed-agents-2026-04-01` header.